**Opus searches inside a Fable conversation in Claude Code**

A Claude Code conversation running Fable may have its codebase searches done on Opus, specifically the model that the `opus` alias resolves to. This happens on a Claude subscription, an Anthropic Console account, or an LLM gateway reached through `ANTHROPIC_BASE_URL`. The searches remain on Fable with Amazon Bedrock, Google Cloud's Agent Platform, Microsoft Foundry, Claude Platform on AWS, or a Claude apps gateway. The agent concerned is the built-in Explore subagent, which otherwise takes the parent conversation's model.